**Q: Does the GitHub token get embedded in the clone URL when I describe a repo for Claude Managed Agents? That's how my old CI scripts did it, and I'm porting to the Java SDK.**

The token has its own builder call, so the URL stays a plain repository address. In the Anthropic Java SDK's beta Managed Agents API, `BetaManagedAgentsGitHubRepositoryResourceParams.builder()` describes a repository with three calls. `.url(...)` identifies which repository you want, `.mountPath(...)` sets the location where it is mounted for the session, and `.authorizationToken(...)` provides the GitHub token.

```java
import com.anthropic.models.beta.sessions.BetaManagedAgentsGitHubRepositoryResourceParams;

var repo = BetaManagedAgentsGitHubRepositoryResourceParams.builder()
    .url("https://github.com/org/backend")
    .mountPath("/workspace/backend")
    .authorizationToken("ghp_your_github_token")
    .build();
```

Hand the finished object to `.addResource(...)` on `SessionCreateParams.builder()` to mount the repository when the session is created.